The optional `weather` skill in Anthropic's On-Call Kit (anthropics/oncall-kit) writes its full status report to one linkable page, but posts to the Slack channel only when a defined event fires. The events are a new incident, trunk blocked or cleared, a health tier crossed, a change in an incident's status, severity or ETA, and a staleness check-in. Its four moods are sunny (merge freely), partly cloudy (some drag, still moving), overcast (expect delays) and stormy (hold and read the report).